**Fix it in the intermediary or on the server? A decision table**

For self-hosted Claude Managed Agents, an intermediary is anything between your server and another system: a proxy, a firewall, a model gateway, or here also an MCP server that inspects headers. Upgrades from 0.16.0 or earlier call for a check of both inbound traffic to the server and outbound traffic to the inference provider whenever a proxy, firewall, or model gateway is involved. The table covers what the server sends out and shows who makes each change.

| Behavior of the intermediary | Applies to | Where to fix | Change |
|---|---|---|---|
| Proxy adds `cache_control` to model calls | From 0.16.0 or earlier | Proxy | Switch the behavior off |
| Proxy filters Claude API requests | From 0.16.0 or earlier | Proxy, else server | Allow the `anthropic-beta` header and the `thinking.block_binding` field; if that's impossible, turn off earlier thinking |
| `anthropic-messages` gateway rejects streaming | From 0.16.0 or earlier | Server | Set `inference.gateway.streaming` to `false` |
| `anthropic-messages` gateway rejects web tools | From 0.16.0 or earlier | Server | Delete every `web_tools` setting |
| MCP server or gateway rejects unknown headers | 0.20.0 with trace export | MCP server or gateway | Allow `tracestate` |

Left alone, the first four behaviors can make model calls from the new release fail.

The web tools row has side effects. After the `web_tools` settings are gone, the server refuses any agent that names a web tool and leaves it on, while other agents lose the tools and receive no error.

The last row differs from 0.18.0 behavior: a 0.20.0 server that exports traces forwards the caller's `tracestate` header next to `traceparent`.